**Q: Is `session_thread_id` optional on `user.interrupt` in Claude Managed Agents? I assumed that leaving it off just targets the primary thread.**

It's optional, but the default is much broader. In Claude Managed Agents (beta), an interrupt with no `session_thread_id` hits every non-archived thread in the session, the primary among them. To stop one thread, name it (Python):

```python
client.beta.sessions.events.send(
    session.id,
    events=[{"type": "user.interrupt", "session_thread_id": thread.id}],
)
```

Sessions with dynamic workflows add three caveats. An interrupt ends no workflow run. An interrupt that names a run's thread stops nothing. And although an interrupt closes the pending tool calls of other child threads, you shouldn't rely on it to close those of a run thread.